Step one of any Claude Managed Agents workflow in the Anthropic PHP SDK is `$client->beta->agents->create()`. It returns an agent object, and only after that object exists can `$client->beta->sessions->create` start a session for it. Both methods sit under the SDK's `beta` property. The snippet assumes `$client` is an `Anthropic\Client` and `$environment` was created earlier.

```php
$agent = $client->beta->agents->create(
    name: 'Coding Assistant',
    model: 'claude-opus-5-6',
    system: 'You are a helpful coding assistant.',
);

$session = $client->beta->sessions->create(
    agent: $agent->id,
    environmentID: $environment->id,
);
```

In production, the first call runs during setup and its ID is stored for later sessions.